**3,110,400 bytes per frame**

The figure 3,110,400 bytes is the total for three planes added together: 2,073,600 bytes of brightness data (1920 * 1080) and two color planes of 518,400 bytes apiece (960 * 540). Multiplying 1920 * 1080 * 1.5 gives the same number. The brightness plane is called Y and the color planes are U and V. This is the memory taken by one 1920x1080 raw video frame from the Zoom Windows Meeting SDK, which arrives in YUV420 (I420) format.